# Decision guide: update an expansion tracker or start one?

Users of the employment-legal plugin from Anthropic's claude-for-legal repository have two related commands for international expansion projects. The choice depends on whether the country already has an expansion tracker, the file that records a project's items and their status.

**Has work happened since the last session on a project already in progress?** Use `expansion-update`. It exists for the case where the tracker needs to reflect the current state. A run recalculates which items are now unblocked, flags overdue ones and surfaces the next priorities.

**Is the country known?** Pass it as the argument, in the form `/employment-legal:expansion-update [country name]`:

```
/employment-legal:expansion-update Germany
```

**Was the country left out?** The command still runs. If multiple trackers exist, the skill asks which country is meant.

**Is it unclear whether a tracker exists?** The skill's opening steps settle the question. Claude is instructed to load the plugin configuration at `~/.claude/plugins/config/claude-for-legal/employment-legal/CLAUDE.md` first, and then to identify the country's tracker at `~/.claude/plugins/config/claude-for-legal/employment-legal/expansion-[slug].yaml`.

**Is there no tracker for the country?** The instruction for this case is to tell the user that no expansion tracker was found for that country and to send them to the kickoff command:

```
/employment-legal:expansion-kickoff [country]
```

| Situation | Command |
|---|---|
| A tracker exists and work has moved | `/employment-legal:expansion-update [country name]` |
| No tracker exists for the country | `/employment-legal:expansion-kickoff [country]` |